**Following the discussion on MCP file inputs**

Anyone tracking how file inputs are being designed for the Model Context Protocol (MCP) can look to the Discord channel `#file-uploads-wg`. Proposals are reviewed and technical matters discussed in a 30-minute working session on a biweekly schedule, and the lead is Anthropic's Den Delimarsky. The channel, the meeting and the lead role all belong to the MCP File Uploads Working Group.